**Sonnet 4.6 is going away on my Pro plan. Which model replaces it?**

Claude Sonnet 5.5 is the model Anthropic named. In its claude.com changelog entry dated November 24, 2026, Anthropic said Claude Sonnet 4.6 would leave the model selector on Free, Pro, Max, and Ultra plans on December 8, 2026, and told users: "Switch your chats to Claude Sonnet 5.5 before then." Since Pro is one of the listed plans, the advice applies to you. Move your Claude Sonnet 4.6 chats over to Claude Sonnet 5.5 ahead of the December 8 date.